A company deciding where to host a Claude workload that runs sandboxed code has four stable options. It can use Microsoft Foundry (hosted on Anthropic), Claude Models on Google Cloud (Anthropic managed), Claude Platform on AWS or the Claude API itself, and each offers the code execution tool at stable status. If the workload depends on Claude Mythos Preview, the supported places for code execution are Microsoft Foundry and the Claude API.